Numbers sitting in a slide's table or legend can become a chart, and so can numbers that the presenter simply describes in a chat message. In both cases the chart is native to PowerPoint, so repositioning elements, changing colors, and restyling labels all happen directly in PowerPoint afterward. Charts of this kind, drawn from deck data or described data, come from Claude for PowerPoint.